**Same verbose setting, different output on two machines**

Two developers on a real-estate listing writer compare logs. Both turned the Claude client up to `logLevel: "debug"`. One sees headers and a request body; the other, whose branch routes messages to pino, sees bare one-line messages.

Neither setup is broken. In the Anthropic TypeScript SDK (`@anthropic-ai/sdk`), the logger determines whether headers and bodies are visible:

* Some loggers, pino among them, print the message text and nothing else.
* The default logger, `globalThis.console`, prints headers and bodies. Node.js and Bun shorten nested values, though, so the `messages` field of a request reads `[Array]` instead of the conversation.

To inspect headers or top-level fields, use the default logger:

```typescript
const client = new Anthropic({ logLevel: "debug" });
```

Sensitive data in request and response bodies might be visible in that output.